**I typo'd the date in my request to Claude, so I edited the Slack message. Is that enough, or does Claude never see edits?**

Claude does see edits, but don't rely on an edit alone. In Claude Tag (Claude working in your Slack workspace), every edit to a sent message delivers Claude a note with the text before and after the change. An edit never starts a new task on its own, though. To be sure the correction is picked up, state it in a new reply in the same thread, for example "Correction: use the 14th, not the 4th." Once Claude is in a thread, replies reach it without another mention.